**Two Code sessions on screen, or a pane in its own window**

To keep one Code session visible in Claude Desktop while starting another, a user can place the new session next to or underneath the current one. Separately, a side pane such as the terminal, diff, preview or plan can be moved out into an independent window. Version 1.44121.1 delivered both layouts on 2026-09-02, and it placed the session arrangement in the View menu under a submenu named Split View.